**Q: New to this. How does the MCP Inspector identify itself to my authorization server? I see a metadata URL flag in examples, but I already registered a client and have an ID and a secret.**

The MCP Inspector, used for testing Model Context Protocol (MCP) servers, offers two ways.

With `--client-metadata-url`, you give the URL of a client metadata document that you host. That document must list the Inspector's redirect URI (by default `http://127.0.0.1:6276/oauth/callback`) in `redirect_uris`, and the authorization server must be able to fetch it.

Your client is pre-registered, so take the second way. Register the Inspector's redirect URI for the client, then pass `--client-id` instead of `--client-metadata-url`. Add `--client-secret` because your client has a secret; a client without one omits that flag.